Handling the people in a Zoom sub account user's webinar involves registrants and panelists. Registrants can be added, fetched, listed, deleted, registered in a batch or given an updated status, registration questions can be listed and updated, and absentees can be retrieved. Panelists can be added, listed, removed individually or removed all at once. The Zoom plugin for Claude (anthropics/knowledge-work-plugins) lists the APIs for each of these actions under the classic OAuth scope `webinar:master`.